# Briefing: running many self-improvement loops, based on Warp's experience

**Subject.** Warp, founded in 2020, builds an AI-powered terminal and agentic development environment on the Claude Platform. Its agents improve through a loop with two skill files: a base skill holds domain instructions, and an improver skill turns accumulated human feedback into small edits to the base.

**Status.** According to the Claude Platform article of August 26, 2026, Warp was running this mechanism at scale across its open-source repo. Three kinds of agent each had their own self-improvement loop: spec-writing agents, review agents and triage agents.

**The broader claim.** That article, "How Warp builds self-improving agents on Claude" by Michael Segner, argues that the task doesn't matter. Any agent improves over time, it says, if a loop is built in from the start to capture human feedback signals and convert them into skill updates. Agents then grow from one-off helpers into capable systems that compound across an organization.

**How many loops.** An organization with several agents must choose between a single improver loop and one per agent. The Warp team advises meeting in the middle. A templated base loop captures what the agents have in common, and domain-specific weights are layered on. Scale matters too: "A handful of improvers can each own one; a hundred should share."

**Measuring progress.** To tell whether the system as a whole is getting better, the team recommends tracking global metrics that people already watch, such as time to merge, contributor count and cost, and passing them back to the improver agents.

**Rollout.** The team recommends a crawl-walk-run approach to deployment.